**Why AI-rewritten resumes led to job simulations**

When applicants can use AI to rewrite resumes in bulk, employers grow frustrated with hiring that depends on those resumes. That diagnosis comes from Brett Waikart, chief executive of Skillfully, as quoted in an Anthropic case study. Rather than repairing a system anchored to traditional credentials, his company built Claude-powered interactive simulations, so that employers observe the skills a candidate can show instead of reviewing the abilities a candidate claims.